Two behaviors collide when a CI identity managed by the Anthropic Terraform provider gets a new name. The rename produces a replacement service account, yet the Claude API refuses to archive the old one as long as a federation rule targets it. The fix sits next to `name` and `description` in the `anthropic_service_account` resource, as a lifecycle setting:

```hcl
lifecycle {
  create_before_destroy = true
}
```